Code that already returns Claude's `thinking` blocks unmodified in later Messages API requests needs no new branch when the blocks start holding short status lines. The standard rules for sending thinking blocks back still cover them, and the blocks should not be edited along the way. This holds for the beta feature named thinking titles, which a streaming request enables through the `"titles"` display value and the `thinking-display-titles-2026-12-01` header.